# Worked example: what a `tool_choice` change does to the prompt cache

An order assistant calls Claude Opus 5 through the Messages API with the Python SDK and uses prompt caching, so its tool definitions, system prompt and earlier messages are cached between requests. It defines three tools: `get_order_info`, `create_invoice` and `send_email`.

**Early turns.** The requests include `tools` and omit `tool_choice`, the parameter that governs whether a tool gets called. Because tools are present, the setting defaults to `auto`. A request that supplied no tools would default to `none`.

**Final turn.** The application wants a confirmation email sent, so it names the tool:

```python
client = anthropic.Anthropic()

response = client.messages.create(
    model="claude-opus-5",
    max_tokens=1024,
    tools=tools,  # get_order_info, create_invoice, send_email
    tool_choice={"type": "tool", "name": "send_email"},
    messages=messages,  # the conversation so far
)
```

Claude Opus 5 now has one permitted move, which is calling `send_email`. Looking up an order, creating an invoice and replying in plain text are all unavailable for this request.

**Cache outcome.** The setting moved from `auto` to `tool` between two requests, and that has a partial effect on the cache.

| Cached content | After the change |
| --- | --- |
| Tool definitions | Still cached |
| System prompt | Still cached |
| Messages | Invalidated |

Returning to `auto` on a later turn is another change, so it invalidates the cached messages again.

**Model condition.** The final request works because Claude Opus 5 accepts forced tool use (the `tool` and `any` types) when manual extended thinking is off. It would return a 400 error on Claude Opus 5.6 or 5.5, Claude Sonnet 5.6 or 5.5, Claude Fable 5.2 or 5.1, and Claude Mythos 5.2 or 5.1.